Limiting a Claude Enterprise organization's covered apps to trusted networks is a job for an owner or primary owner, since admins have no ability to edit the list. The work has a few parts: enable the **IP allowlist** toggle, use **Add IP range** to type addresses or ranges separated by commas, press Enter, and finish with **Save** and a confirmation. Unsaved edits do nothing. This beta setting lives in claude.ai on the **Organization and access** page under **Organization settings** (claude.ai/admin-settings/organization#ip-allowlist).